**Our firm has Claude, so I assume access to Daloopa and S&P Global data is included for investment memos. Is that right?**

Don't assume so, because two separate conditions apply. First, drafting investment memos from connected financial platforms uses capabilities available to Claude Enterprise customers, so confirm which Claude plan your firm has. Second, the financial data connectors, which give Claude access to providers such as Daloopa and S&P Global, may require an existing subscription or license with the underlying provider.

Before you plan a memo around a particular data source, check both points: that your organization is a Claude Enterprise customer, and that it holds whatever subscription or license the provider requires for the data you want Claude to pull.